**Q: Our signup flow feels long. I believe the usability part of Anthropic's design-critique skill looks for steps that could be cut, not just for confusing buttons. True?**

True. "Are there unnecessary steps?" is one of four questions in the Usability check, the second dimension of the skill's critique framework. The other three ask whether the user can accomplish their goal, whether the navigation is intuitive, and whether interactive elements are obvious. A signup flow would therefore be examined for extra steps along with how clearly its controls and navigation come across. The design-critique skill ships in the Design plugin in the GitHub repository anthropics/knowledge-work-plugins.